**Q: Every Mythos model handles system messages placed later in a conversation on bedrock-runtime, right? We run Claude Mythos 5.**

No, Claude Mythos 5 is the exception. A mid-conversation system message is a `role: "system"` entry appended to the Messages API `messages` array. On Amazon Bedrock (bedrock-runtime), these messages work through InvokeModel only, not Converse, on these models:

- Claude Fable 5.2, Claude Fable 5.1 and Claude Fable 5
- Claude Mythos 5.2 and Claude Mythos 5.1
- Claude Opus 5.6, Claude Opus 5.5, Claude Opus 5 and Claude Opus 4.8
- Claude Sonnet 5.6 and Claude Sonnet 5.5
- Claude Haiku 5.5

With Claude Mythos 5 on bedrock-runtime, either migrate to one of these models or put your instructions in the top-level `system` field.